**I look after phones for a Claude Enterprise org that uses a customer-managed key. Some people are on old Claude app versions, and I've heard their chat searches go out in the URL. What should I do about it?**

Update the apps. Move Claude for iOS to 1.260916 or later and Claude for Android to 1.261123 or later, and chat search terms stay out of the request URL. On earlier versions, chat search sends the terms in the URL, where they might be recorded in logs outside your customer-managed encryption key (CMEK).

These version numbers concern chat search specifically. Search boxes that look up items by name, including the search panel in the mobile apps' side menu, send typed terms in the request URL with no version cutoff attached.